**What's the minimum setup for Claude Haiku 4.5 or Claude Opus 4.5 to stop and consider a tool's output before calling the next tool?**

The behavior you want is called interleaved thinking: reasoning that happens after a tool returns and before the next call or the answer. On the Messages API, these two models need a pair of things at the same time:

1. Extended thinking, which is deprecated.
2. The beta header `interleaved-thinking-2025-05-14`.

Neither item is enough alone. Claude Haiku 4.5 and Claude Opus 4.5 interleave only when the deprecated extended thinking and the beta are both in place, which is why their status for this feature is Beta rather than Available.